A Messages API stream on Claude Platform carries deltas, the incremental pieces of a response that is still being produced. These deltas include three kinds of content: text, tool use, and extended thinking. Streaming therefore applies to responses in which Claude uses tools or thinks at length, and not only to prose answers. The pieces are sent with server-sent events.